All connected platforms at standard search depth is the default for brand discovery in the Brand Voice plugin when no settings file exists. When one is present, it can supply the company name, which platforms are enabled, a standard or deep search preference, a limit on max sources, and locations under the heading "Known Brand Materials". The discover-brand skill directs Claude to look for these settings in `.claude/brand-voice.local.md`.